NIST's paper on crypto agility covers how to approach a transition to systems that can swap cryptographic algorithms without major rework. Anthropic Cybersecurity Lead Michael Moore cites the paper in the post-quantum cryptography part of "Seven security projects for defenders to start now," published December 18, 2026, and he calls moving to such systems a good idea.